To keep shared notes fresh, a bakery's developer added a line to his production-planning agent's instructions: reopen a notes file every turn. He assumed that only touching the notes refreshes them.

The line is unnecessary whenever the agent already uses tools. A self-hosted Claude Managed Agents (beta) worker checks its sync interval after every call to a tool that runs in the sandbox, including `bash`, `read` and custom tools. The call may have nothing to do with memory. If the interval (15 seconds by default) has passed since the last sync, the worker syncs: it writes memories that changed in the memory store to disk and uploads files the agent changed.

No timer runs in the background. While the agent works without calling such a tool, the interval can pass with no sync.